**I'm wiring up my HTTP client for creating environments on the Claude API. Which Anthropic-specific headers does that call understand?**

Create Environment (`POST /v1/environments`, in beta) accepts three, and each is marked optional. `anthropic-version` is a string. `anthropic-beta` is an array that names the beta version or versions you want to use. `anthropic-workspace-id` is a string. A typical request sets the beta header to `managed-agents-2026-04-01`, alongside the content type and authorization headers:

```bash
curl https://api.anthropic.com/v1/environments \
    -H 'Content-Type: application/json' \
    -H 'anthropic-version: 2026-10-21' \
    -H 'anthropic-beta: managed-agents-2026-04-01' \
    -H "Authorization: Bearer $ANTHROPIC_API_KEY" \
    -d '{"name": "python-data-analysis"}'
```